Strict tool use is what a developer gets on Claude Platform by setting `strict: true` on tools. It relies on the same grammar pipeline as structured outputs, the feature that makes responses follow a JSON schema, so both fall under one qualified zero data retention (ZDR) eligibility. Prompts and Claude's outputs are not stored, the JSON schema alone is cached for up to 24 hours since last use, and restrictions apply to Covered Models.